API tracing gives OpenTelemetry visibility into a Managed Agents session. Its coverage includes the session and the work that the agent does there, such as model requests and the tools that the API runs. Use it when those steps are what you need to inspect. SDK tracing in the Anthropic SDK has a different scope: the requests that your code sends and, in Python, TypeScript, and Go, the tools that the session tool runner or a self-hosted sandbox's environment worker runs.